# Support desk: three tickets about browser use results

All three tickets concern applications that run Claude's browser use tool (`browser_toolset_20260801`) and return `browser_state` blocks, the structured tab and side-effect reports that the API renders as text.

**Ticket 1: "A tab's title changed during `screenshot`, we sent the block, and no tab context was rendered."**
The result held only an image. Without a `text` block, the API renders and remembers nothing, and the Tab Context footer waits for the next result that has text plus `browser_state`. Add a brief line such as `Screenshot captured.` beside the image. A block that reports a download event is exempt: its lines become a text block and the footer follows.

**Ticket 2: "The footer names a tab that isn't active, and nothing says `(current)`."**
Both are expected. `- Executed on tab_id:` uses the call's own `tab_id` input when there is one and the active tab only otherwise. Lines under `- Available tabs:` show ID, quoted title and URL and never carry that marker. If `tabs` is empty and the call had no `tab_id`, the footer is omitted entirely.

**Ticket 3: "Should we list a running download on every result?"**
No. Each event is sent once. Take a click on "Download price list (CSV)" (`ref_8`): its result reports the start, using the final URL after redirects.

```json
{
  "type": "download_started",
  "download_id": "dl-1",
  "url": "https://example.com/pricing/price-list.csv"
}
```

Calls in between say nothing about `dl-1`. If the file finishes during a later `screenshot`, that result carries the image, a text block and `download_completed` under the same `"dl-1"`. One block may hold only one entry per `download_id`, so a file that begins and ends inside the click reports `download_completed` alone.